**I assumed any Claude API account could script the GitHub repos on a Claude Tag Bundle. Is that generally available?**

No, there are two limits. First, the Claude Tag API is open only to Claude Enterprise organizations, so an account outside one can't use it. Second, managing a Bundle's repositories (the GitHub repositories that a Bundle lets Claude use where it's attached in Slack) is a beta feature. Its beta header is:

```
experimental-claude-tag-2026-10-21
```

The Python SDK reflects that status too: the methods live under the `beta` namespace, at `client.beta.organization.claude_tag.bundles.repositories`.